**Got a prompt injection against Claude. Anything to read before I submit it?**

Read the program policy for Anthropic's Model Safety Disclosure Program on HackerOne. Anthropic asks reporters to review it before submitting, and it covers three things:

- **Scope:** which issues the program covers.
- **Reporting guidelines:** how to make your report.
- **Report contents:** what to include in your submission.

Prompt injections are among the model safety issues in Claude that Anthropic wants reported through this program, together with jailbreaks and harmful outputs, so you are headed to the right place. Submissions go to a disclosure program, which means there is no payment for a report.